**`tool_name` and `tool_source` on Cowork's `tool_decision` event**

`tool_name` gives the name of the tool in a permission decision exported by Cowork's OpenTelemetry monitoring (Team and Enterprise plans). A tool from an MCP server, such as a connector, is recorded as the literal `mcp_tool`. The exception is an MCP tool that replaces a built-in tool such as `Bash`, which takes that tool's name. `tool_source` states where the tool comes from: `"builtin"` for a built-in tool, and `"mcp"` or `"sdk_host_builtin_mcp"` for a tool from an MCP server.